**An inherited project pinned to an old version**

Wen took over a C# tool that drafts product descriptions for an online ceramics shop. The project references the NuGet package `Anthropic` at a 3.X version. Because of the name, Wen assumed it was Anthropic's own library and was puzzled about where the code came from.

The name is misleading at that version. Versions 3.X and below of the `Anthropic` package were used for the tryAGI SDK, a community-built client, and not for the official Anthropic SDK for C#. That community project has since moved to its own NuGet package, `tryAGI.Anthropic`. The `Anthropic` package became the official SDK as of version 10.

Wen has two paths. To keep the former client, the package reference changes to `tryAGI.Anthropic`. To use the official SDK for the Claude API, the project needs `Anthropic` at version 10 or later.